Three outputs come from `/claude-api prompt-audit`, the Claude Code command that looks for prompt text and request code written for a different model. It reports findings, proposes edits as a diff, and names what it deliberately left untouched.

```text
/claude-api prompt-audit
```

The developer therefore reviews a patch, not a rewrite. In an example run on a support-desk agent, the untouched items were the refund window, the tone requirement, and the quality bar.